`Value` is the field that carries the number in three Anthropic Go SDK structs: `BetaInputTokensTriggerParam`, `BetaToolUsesKeepParam` and `BetaInputTokensClearAtLeastParam`. They configure `BetaClearToolUses20250919EditParam`, the beta Claude API edit that clears old tool results, but they attach differently. The keep and clear-at-least structs are assigned straight to `Keep` and `ClearAtLeast`. The trigger struct is passed by pointer to `OfInputTokens`, since `Trigger` is a union. The numbers below are examples.

```go
Trigger:      anthropic.BetaClearToolUses20250919EditTriggerUnionParam{OfInputTokens: &anthropic.BetaInputTokensTriggerParam{Value: 30000}},
Keep:         anthropic.BetaToolUsesKeepParam{Value: 3},
ClearAtLeast: anthropic.BetaInputTokensClearAtLeastParam{Value: 5000},
```